A rowing coach asks Claude for a day of meals for one of her athletes. She then has to send follow-up messages: how many calories is that, how big is a portion, and when should he eat it?

She can answer those needs up front with quality guidelines, a numbered list in the prompt of what the output should contain. The athlete meal planning prompt in the Claude with Google Cloud's Vertex AI course added these six:

```
Guidelines:
1. Include accurate daily calorie amount
2. Show protein, fat, and carb amounts
3. Specify when to eat each meal
4. Use only foods that fit restrictions
5. List all portion sizes in grams
6. Keep budget-friendly if mentioned
```

In that prompt the list follows the request for a one-day meal plan and the athlete's height, weight, goal and dietary restrictions. The last guideline is conditional and applies only when budget is mentioned.